**Q:** Claude asked "Shall I deploy?" and ended its turn. Then my tests finished, I sent the result, and my harness let the next `deploy` call through since the last message had the `user` role. What went wrong? (Messages API, async tools.)

**A:** Your harness counted a message that no person wrote. With async tools, you first answer a slow call with a `tool_result` whose `status` is `"running"`. If Claude ends its turn before the work finishes, you can deliver the outcome in a new `user` message that contains only late results. That message comes from your application, so it must not count as approval of a risky call in Claude's next response. Record approval from the approver directly, and have your code refuse `deploy` until that record exists.